**Q: We're rolling out Claude Desktop on 3P to a new team, and I'd rather not have each person type in server details by hand. Is there a way to set up the SSH connections for them in advance?**

Use the `sshConfigs` setting, which pre-configures connections for SSH remote sessions in Claude Desktop on third-party (3P). These are Code sessions whose Claude Code engine runs on a machine reached over SSH. A user starts one by opening the environment picker in Code and picking an SSH host, or by adding a host with its address, port, and an identity file. Keep `sshConfigs` separate in your mind from `sshHostAllowlist`, which is the setting that decides which hosts users can connect to. Claude Desktop 1.40609.0 or later is required.